After an unexpected error, an audiobook production tool written in Python leaves a mess: narration jobs keep running, finished chapters go unreported, and the saved conversation claims that work is in progress.

The tool uses async tools on the Claude Messages API, which mark slow calls as `running` until a later result arrives. Anthropic's example Python loop puts its cleanup in a `finally` block, which runs on every exit, including a failed request or an error during a wait. The block adds the final results that weren't sent to `messages`, stops the work of each running call, and ends each of those calls with a `failed` result.

The cleanup doesn't answer any call to the `wait` tool. The loop stores a response only once each of its calls has a result, so a wait call that was being held unanswered isn't in `messages` when the loop stops.